One unavailable product does not stop a plan for an event, trip or project. The step it belonged to either gets an option that is in stock or is marked with a note that the item is unavailable while the remaining steps proceed, and no part of the plan is built around the out-of-stock item. Claude is given this rule by the `planning-goals` skill, part of the shopping agent in Anthropic's GitHub repository anthropics/commerce-agents.